**Q: My loop takes `response.content[-1]` as the tool call. It worked for days with Claude's browser use tool, and now the agent misses steps. What's going on?**

Your code assumes one call per turn, and the browser use tool (`browser_toolset_20260801`) makes no such promise. A response can contain a single `tool_use` block or several, so picking one position loses the others. Every missed call also lacks a result, which makes the API reject the following request. Iterate over the whole list, as in this Python SDK loop:

```python
for block in response.content:
    if block.type != "tool_use" or block.toolset_name != "browser":
        continue
    # run block.name with block.input, then record its result
```

Process the blocks in the order they appear.